A small relay service sits between Claude and a live-captioning display at a conference. It forwards each piece of a response the moment it arrives and keeps nothing afterward. The service runs in a tight container, so its developer wants to hold less in memory.

For this case, the Claude API Python SDK offers a low-level streaming form: pass `stream=True` to `client.messages.create()`. The call then gives back the raw event iterator, and the code loops over the events directly.

```python
for event in client.messages.create(
    model="claude-opus-5-6",
    max_tokens=64000,
    messages=[{"role": "user", "content": "Write a story"}],
    stream=True,
):
    print(event.type)
```

The generally recommended helper is `messages.stream()`, which accumulates state and provides `text_stream` and `get_final_message()`. The `stream=True` form is the alternative when only raw events are needed and lower memory use matters, as with this relay.